Participants, agent templates, campaigns, integrations and onboarding each show up in tool names that Claude can call. The participant tools are `participant_invite` and `participant_search`, and the agent template tools are `agent_template_get` and `agent_template_search`. Alongside them sit `campaign_get`, `integration_manage` and `onboarding_start`. All seven belong to the tool list of the Perspective AI connector in the Claude marketplace.